**`tool_removal` / `tool_addition`**

`tool_removal` and `tool_addition` let a Claude API harness withdraw tools and re-offer them partway through a conversation. They are the way to change tool availability when a mode such as plan or read-only is entered. Swapping the `tools` list in place counts as an edit under preserved thinking, since on models such as Claude Mythos 5.1 and Opus 5.5+ a `thinking` block's `signature` records the set of `tools` of the conversation that produced it.